**Q: Our onboarding notes say Claude Code's login and API Console links go to console.anthropic.com, but I'm seeing platform.claude.com. Which is right?**

What you are seeing is right, and the onboarding notes describe the older address. Claude Code 2.1.7, released January 14, 2026, changed the OAuth and API Console URLs from console.anthropic.com to platform.claude.com.

The change covered two kinds of URL in Claude Code:

- the OAuth URL, which is used during login
- the API Console URL

A link to platform.claude.com is therefore the expected one from version 2.1.7 onward. It is worth updating your team's notes to the new domain so the next person isn't confused by the mismatch.